Someone responsible for several companies may need to move from one set of QuickBooks books to another while working in Claude. That switch can be made inside a single conversation. The feature is part of the Intuit QuickBooks Plugin, whose listing says: "If you manage more than one company, switch between them in a single conversation."